# Worked example: piloting Claude Code on Microsoft Foundry

An admin manages Claude Code from the Enterprise Admin Console with in-app Entra ID sign-in, in which Claude Code signs developers in to Microsoft Foundry itself. The company's computers keep managed settings for something that the console can't set.

**Naming the organization.** With sign-in from Claude Code already turned on, the admin goes to **Organization settings > Organization and access**, ignores the **Parent organization ID**, and copies the **Organization ID**. The managed settings held no other organization's ID, so a single string is enough. The admin deploys it to the pilot developers only:

```json
{
  "forceLoginOrgUUID": "xxxxxxxx-xxxx-xxxx-xxxx-xxxxxxxxxxxx"
}
```

**Counting downloads.** **Report desktop usage to this organization** is on, so the console's Claude Code page counts the members who downloaded settings since the last saved change, a group policy edit included. The Team table on the Desktop usage page adds each member's Claude Code version and last download time for the chosen period. These numbers show only that the settings arrived.

**Checking the sign-in.** The admin asks a pilot developer to run `/status`. There's no **Microsoft Foundry sign-in** row, and **Managed settings (remote)** says `your admin can allow browser sign-in on the admin console's Claude Code page`. The sign-in flow is `broker` and browser sign-in isn't allowed, so the developer's own credentials are signing model requests.

**Switching over.** After telling developers, the admin turns on **Allow Claude Code to sign in with the browser instead of the Entra broker**. The developer, on Claude Code 2.1.345 or later, runs `/login`. `/status` now has a **Microsoft Foundry sign-in** row with `signed in` and `login.microsoftonline.com`. It also shows the developer's Entra ID account, because Microsoft's access token names it.